**Why Claude can't fetch a missing package in its sandbox**

A task that depends on a Python library outside the pre-installed set can't be fixed by having Claude download that library mid-run. Fetching a package needs a network, and the sandbox has internet access fully turned off and permits no outbound connections. Code there has to work with the libraries that ship in the container, such as scipy or openpyxl. This security restriction is a property of the container used by the Claude API code execution tool.